Two idle events for the same Claude Managed Agents session arrive with different event ids, and the remote deletion of the route signature `slack_route_sig` from session metadata may fail. Anthropic's Slack bridge (`managed-agents/slack` in claude-quickstarts) accounts for both problems, and it asks forks to preserve an order: read the metadata, verify the signature, make the first Slack call only then, and delete the signature after delivering. The mechanisms it uses are an in-memory record of delivered sessions and a per-session lock taken immediately after verification.